`/ip-legal:fto-triage`, the freedom-to-operate triage skill in Anthropic's claude-for-legal ip-legal plugin, prescribes a tone that is technically precise and proceeds element by element. Every flag must be specific to a claim element or a known patent. The body of the memo carries no hedging prose, because the guardrail statements at the top and bottom already define the scope. By the end, the reader should know what the triage looked at, what it didn't, and what the next step is.